**A bike-share bot and two ways to wire one function**

Riders of a city bike-share scheme ask a chat helper which docks have free bikes. The team has one internal dock lookup and two prototypes: one calls the Messages API with `claude-sonnet-5-6`, and the other uses Managed Agents. A new hire copies the wiring from the first prototype into the second and cannot work out where the calls show up.

The dock lookup is a custom tool, a function the developer defines for Claude, and its usage differs by product.

| Product | Where the tool is declared | How the exchange appears |
| --- | --- | --- |
| Messages API | The request's top-level `tools` parameter | Results are sent back as `tool_result` blocks |
| Managed Agents | On the agent, with `type` `"custom"` | Calls arrive as `agent.custom_tool_use` events |

For the second prototype, the new hire declares the lookup on the agent with `type` `"custom"` and handles `agent.custom_tool_use` events.